# Configuration Review: `claudeAiImport` for a Claude Desktop on 3P Rollout

An administrator proposed these values under `claudeAiImport` in the managed configuration for Claude Desktop on third-party (3P). The stated goal was to let staff import both their claude.ai chats and the tasks and Code sessions already on their laptops.

| Key | Proposed value |
|---|---|
| `enabled` | `true` |
| `allowedOrganizationUuids` | the company's claude.ai organization |
| `bannerBehavior` | `off` |

**`enabled`: correct and required.** The import wizard is off by default. Without `true`, users find either no **Import & export** page in Settings, or a page with no **Import…** button that reports import is turned off.

**`allowedOrganizationUuids`: conflicts with the goal.** Listing organizations leaves one way to import, which is signing in to claude.ai to a listed organization. Sign-ins to any other organization or to a personal account are refused. The same key also turns off the wizard's options to import from a file and from earlier sessions on the computer. Staff would get their claude.ai chats but could not use the wizard for their local sessions. Either leave the key unset or drop local sessions from the goal.

**`bannerBehavior`: works, with a visible effect.** The value `off` hides the **Pick up where you left off** prompt. That prompt otherwise appears on a new chat or task when Claude Desktop finds earlier Claude sessions on the computer that haven't been imported, and its **Start import** button opens **Settings > Import & export**.

**One behavior that two of these keys don't govern.** Sessions from an earlier third-party configuration on the same computer can be imported automatically. Changing `enabled` or `allowedOrganizationUuids` has no effect on that automatic import, so neither key is a way to control it.